The new operations lead at a crypto startup has been asked to tell her team which accounting chores the TRES Finance Plugin for Claude Code can help with. She needs the names of its skills, the task-specific parts of the plugin, with a few words on each.

The marketplace listing shows six included skills. `tres-asc845-swap-reprice-skill` reprices swap legs under ASC 845, and `tres-asset-balance-validation` checks wallet balances against DeBank. `tres-cost-basis` manages cost basis calculation, while `tres-data-collection-commit` triggers on-chain data collection for wallets already onboarded. `tres-erp-rule-suggestions` guides the creation of ERP accounting rules, and `tres-explorer-tx-to-ledger` adds a blockchain explorer transaction to the TRES Finance ledger. With those six names, she can match each teammate's recurring chore to the skill described for it.